A veteran grant writer has seen software made for sales teams relabeled for charities. Before she trusts a new tool, she asks whether anyone who does her job tested it.

For the Claude for Nonprofits plugin, released on October 26, 2026, Anthropic says it built the skills with its Design Partner Circle. That group includes about 30 organizations. They range from small teams serving one region of the United States to international organizations operating in dozens of countries. Their work covers education, economic mobility, health, humanitarian response, and more, and many are funders themselves. In fall 2026, fundraisers, operations leads, and chiefs of staff at many of these organizations tried early versions of the skills on real work and reported what wasn't working. Anthropic says it brainstormed, iterated, and updated its solution based on that feedback.